A private certificate authority adds one step to allowing a Git host in self-hosted Claude Managed Agents. If the host uses one, you must trust that authority. The step comes after listing the host in `git.allowed_hostnames` in the server's settings file, and after any `git.private_hostnames` entry needed for a private address. Applying the change is the last step.